**There's a "Send to Claude" checkbox when I write comments in Claude Docs. I cleared it earlier and it's still cleared. Shouldn't it reset each time?**

No, what you're seeing is how it's meant to work. The "Send to Claude" checkbox is selected to begin with, but from then on it stays however you last left it in that particular doc. Since you cleared it, it remains cleared there until you select it again. The checkbox appears in the comment box only where Claude is available in the doc, and it comes before the send button.